**Partial output and a "still running" note**

A Claude Code result that contains partial output, together with a statement that the command continues in the background, comes from a shell command that ran up to its time limit. Both details, the output so far and the note about background execution, were added on October 26, 2026. Version 2.1.311 listed them as an improvement to shell commands that reach their timeout.